Admin API keys became manageable in Anthropic's `ant` CLI with version 2.20.0 on 2026-12-14, which added listing, reading, updating and deleting them. That release also added the `key_type` field and let the API key list be filtered by type and by principal. Deletion did not last: version 2.23.0, released on 2026-12-21, removed the endpoint that deletes Admin API keys.